A cache breakpoint is the `cache_control` marker used for prompt caching in the Claude API. When it moves to the latest user message on each turn, the request writes only the newly added conversation content to the cache and does not write the whole prompt again. The Claude Cookbook's example (August 14, 2024, `claude-sonnet-4-5`) wrote 187,360 tokens on turn 1, when the system prompt holding Pride and Prejudice was first stored, and then just 36, 258 and 305 tokens on turns 2, 3 and 4.